**Q: I've been downloading our training numbers by hand from the Org reports page in Claude Academy. Am I right that the new Admin API endpoint gives our software basically the same data?**

That's right, with one qualifier: Anthropic describes the records as "nearly the same," not identical. The read-only Admin API endpoint `GET /v1/organizations/academy/enrollments` lets an organization's own software read almost the same enrollment records that people with analytics access can already view and download on Claude Academy's Org reports page. What changes is who does the reading. The Org reports page is for a person with analytics access, while the endpoint delivers the records to your systems. It is available to eligible Claude Enterprise organizations.